With an hour to review a large pull request, an engineer wants to know where her attention finds problems that automation misses.

The Anthropic Terraform provider's REVIEW.md directs most effort to where the `breaking-changes` CI job, which compares the base and head providers, is blind:

- everything that happens while talking to the API: `Configure`, `Create`, `Read`, `Update`, `Delete` and `ImportState`, reading the models' `json` tags and marshalling, not only the schema
- value rules whose limits never show in an error message: regular expressions, custom validators and semantic equality
- `RequiresReplaceIf` and `ModifyPlan` conditions that depend on particular values or on one field changing alone
- the contents of files the provider reads
- state upgraders, import parsing, sensitivity and version gates

She still reports any break that the job should also catch.